Marta maintains a billing service, and a rounding bug has beaten her twice. Both earlier fixes looked right and then fell apart under testing. This time she wants a careful answer more than a fast one.

Claude Code has an effort setting for this case. Effort controls how deeply Claude reasons, and `/effort max` pushes that depth to the top of the scale. Marta types the command first and describes the bug afterward:

```
/effort max
```

Claude takes longer to respond and explores more branches of the problem, so the answer is more likely to hold up under scrutiny. Because of the extra time, she keeps this setting for hard problems where a wrong answer would cost her an afternoon, and she steps away from the desk while Claude works.